**How one caller could end up with another caller's resources**

Moving an identity provider to HTTPS for self-hosted Claude Managed Agents, which upgrades from 0.17.0 or earlier require, can reassign ownership by accident: a person may be locked out of what they own or may take over what belongs to a colleague. To prevent that, stay with the same provider and don't proceed unless each caller's ID is identical at the new address. Two values must survive the move, because the server records ownership by them: the issuer entry's `name` and the subject chosen by `subject_claim`.